**No migration when Anthropic's own tools keep the transcript**

Migration work for preserved thinking, the Claude feature that invalidates `thinking` blocks after earlier conversation content is edited, concerns code that builds the history sent to the API. Some applications hand that job off and can stop before starting. That covers history managed by Claude Code, by claude.ai or by Claude Managed Agents. A fourth case qualifies only while the application supplies an unchanging system prompt, and falls back into scope once the prompt varies: the Claude Agent SDK.